A backend developer on an e-learning authoring platform wrote a webhook handler that looks for the new approval state in the notification body. The lookup always comes back empty.

The `user_profile.program_status_updated` event, which Claude Platform sends when a customer's Enterprise Frontier Safeguards (EFS) status might have changed, carries no status. Its payload looks like this:

```json
{
  "type": "event",
  "id": "whe_8c1d3e7a2f9b4d6e0a5c7f1b3d9e2a4c",
  "created_at": "2026-11-20T17:02:41Z",
  "data": {
    "type": "user_profile.program_status_updated",
    "user_profile_id": "uprof_011CZkZCu8hGbp5mYRQgUmz9",
    "id": "uprof_011CZkZCu8hGbp5mYRQgUmz9",
    "organization_id": "org_011CZkZBj9RsYd3wNcHvKq6t"
  }
}
```

The top-level `type` is `"event"`, and the specific event name is in `data.type`. The customer's user profile is named by `data.user_profile_id`. His handler should take that ID, call `GET /v1/user_profiles/{id}`, and read the current status and features from `programs.efs` in the response.